# Reference card: `--upgrade`, `--prune` and `--force` in `ant apply`

By default, `ant apply` (the `ant` CLI command, 1.30.0 or later, that keeps Claude API resources in sync with files) leaves pinned commits, orphaned resources and outside edits alone. Each of these three flags overrides one default.

## `--upgrade`: move a GitHub skill forward

A skill reference may be a URL shaped like `https://github.com/<owner>/<repo>/tree/<branch>/<dir>`, such as a directory in Anthropic's open-source skills repository, github.com/anthropics/skills. The command downloads that directory, uploads it, and holds it at the resolved commit. The pin lasts until you run with `--upgrade`. Private repositories require `GITHUB_TOKEN`.

## `--prune`: remove resources whose files are gone

When a managed file is deleted, its resource survives and the command prints a warning. `--prune` removes the resource: skills are deleted, and the other kinds are archived. A rename also calls for it, because the new file name declares a new resource while the old one remains until pruned.

## `--force`: get past `refusing to apply`

Edits made outside the files block the plan. For a deployment, a pause or unpause qualifies, even the automatic pause that follows a failed run. Three cautions apply:

- The flag overwrites every other outside change as well, so verify that nobody made any.
- It leaves a paused deployment paused.
- It should be passed for one apply only, after a fresh check each time.

A refusal on an untouched deployment may come from the CLI version: some older releases treat the `async_tools` field of the deployment response as an edit. Version 2.18.0 or later avoids this, and it refuses a deployment paused or unpaused since its last apply, including by the server.